**Adding a certificate to a tunnel**

To give a tunnel a new certificate through Anthropic's API, send a POST to that tunnel's certificates path along with the required `anthropic-beta` header:

```http
POST /v1/tunnels/{tunnel_id}/certificates
anthropic-beta: mcp-tunnels-2026-06-22
```

The same path called with GET lists certificates instead, so the method matters. This POST operation is named Create Tunnel Certificate and belongs to the Tunnels API, a research preview that Anthropic may alter with no deprecation period.